**Planning worksheet: choosing the model list for a Claude refusal retry**

Application code that resends a declined Claude request (one that returned `stop_reason: "refusal"`) works from an ordered list of models. Fill in the four parts below before fixing that list.

**1. Which models are in use?** Retrying a refused request on another model is supported for twelve model IDs:

| Family | IDs |
|---|---|
| Fable | `claude-fable-5-2`, `claude-fable-5-1`, `claude-fable-5` |
| Mythos | `claude-mythos-5-2`, `claude-mythos-5-1`, `claude-mythos-5` |
| Opus | `claude-opus-5-6`, `claude-opus-5-5`, `claude-opus-5` |
| Sonnet | `claude-sonnet-5-6`, `claude-sonnet-5-5` |
| Haiku | `claude-haiku-5-5` |

**2. Where does the app run?** The technique is stable on seven platforms: Claude API, Amazon Bedrock, Amazon Bedrock (bedrock-runtime), Claude Platform on AWS, Claude Models on Google Cloud (Anthropic managed), Claude Models on Google Cloud (Google managed) and Microsoft Foundry.

**3. Do the request settings suit each later model?** Being a retry earns no exemption, and the model that receives the request applies its usual validation. List the settings that the first request carries and confirm each one against the second model.

**4. What does the switch do to prompt caching?** The second model begins with a cold cache, and the retry writes the prompt into it. Note whether a token is returned for the models involved. On models that return one, redeeming fallback credit avoids the cost of that write, so add the redemption to the plan.